"Can it ask me before it books anything?" The owner of a dog-boarding marketplace wants her agent limited to partner kennels' sites and paused for a yes at key moments. Her developer has begun putting those conditions inside the code that controls the browser.

The SDK browser and computer toolsets (beta, Python and TypeScript) already have a place for such rules, ahead of the driver, which is the developer-supplied code that operates the browser or desktop. A tool call from Claude follows this order:

1. The SDK runs the checks the developer configured, for example a URL policy for `navigate` or an approval callback.
2. A call that passes is sent to the driver. One that does not pass never reaches it.
3. The SDK builds the `tool_result` from whatever the driver returns.

A URL policy suits the site limit, and an approval callback suits the confirmation step.